**Questions raised by combining tools and thinking**

A developer who builds a tool loop on the Claude API and also wants thinking faces several practical questions. Which blocks should the application return to the API? What happens if something changes during a turn? How does tool choice fit in, and at what points does thinking show up? The two features work together on Claude Platform, and these questions are governed by the rules for thinking with tool use.